**Claude Fable 5.1 upgrade checklist for preserved thinking**

Claude Fable 5.1 asks nothing extra of a client that switches a conversation to it from Claude Opus 5, Claude Fable 5 or another earlier model whose `thinking` blocks it reads. Send the history as it stands. The Claude API keeps the older blocks and feeds them to Claude Fable 5.1. Because the model receives them, they are counted in the request's input tokens.